A QA manager notices that her company's developers now produce changes far faster with AI coding agents. Leadership asks whether quality will hold by itself, and she wants evidence from a larger organization.

Niklas Gustavsson, Chief Architect and VP of Engineering at Spotify, spoke to this in the Office Hours interview with Anthropic's Boris Cherny. He said Spotify was keeping its quality metrics neutral while significantly improving its speed, and he added: "But that does not come for free."

The cost he described had two parts. Spotify had needed to invest in test automation, and he thought it would have to continue investing in reliability practices, some of which were changing in the transition. Gustavsson also warned of a real risk of slipping on quality for a team not very actively investing in it. The manager's honest answer is that holding steady took ongoing work at Spotify.